Geographic diversity is something Anthropic says it actively prioritizes in its program for people who lead local Claude communities. Eligibility extends to any background and any part of the world, and several members from one city are welcome to take part at once. The global program with these terms is called Claude Community Ambassadors.